**Code review: a membership lookup script for the Claude API**

A teammate submitted this shell command, meant to call the Claude API's Get Workspace Member endpoint:

```bash
curl https://api.anthropic.com/v1/organizations/workspaces/user_01WxYzAbCdEfGhJkMnPqRsTu/members/wrkspc_01AbCdEfGhJkLmNpQrStUvWx \
    -H "Authorization: Bearer $ANTHROPIC_API_KEY"
```

**Blocking: the two IDs are swapped.** The endpoint is `GET /v1/organizations/workspaces/{workspace_id}/members/{user_id}` on `https://api.anthropic.com`. The segment after `workspaces/` takes `workspace_id`, the Workspace's ID, and the segment after `members/` takes `user_id`, the User's ID. Both path parameters are plain strings, so their type gives no hint about which goes where. The prefixes help: in Anthropic's example response the Workspace ID is `wrkspc_01AbCdEfGhJkLmNpQrStUvWx` and the user ID is `user_01WxYzAbCdEfGhJkMnPqRsTu`. The submitted command puts the `user_` value in the Workspace position and the `wrkspc_` value in the user position.

**Non-blocking: there is no version header.** Get Workspace Member accepts an `anthropic-version` header, a string, and lists it as optional, so omitting it is permitted. Anthropic's example request includes it with the value `2026-10-21`, and I suggest matching that example.

**Approved as written:** the host and the fixed parts of the path are correct.

Here is the command with both changes applied:

```bash
curl https://api.anthropic.com/v1/organizations/workspaces/wrkspc_01AbCdEfGhJkLmNpQrStUvWx/members/user_01WxYzAbCdEfGhJkMnPqRsTu \
    -H 'anthropic-version: 2026-10-21' \
    -H "Authorization: Bearer $ANTHROPIC_API_KEY"
```

The `wrkspc_` value now follows `workspaces/`, and the `user_` value follows `members/`.